**I can see my earlier side questions dimmed at the top of the Claude Code `/btw` overlay. How do I actually reread those answers? Shift plus arrow keys seems to do nothing in my terminal.**

Stepping through earlier `/btw` answers requires Claude Code v2.1.257 or later, so check your version first. On those versions, `Shift+Left` in the overlay moves to older answers and `Shift+Right` brings you back toward the current one.

Some terminals don't report `Shift` together with arrow keys. For those, `[` and `]` do the same job as `Shift+Left` and `Shift+Right`. A third option is `Tab` and `Shift+Tab`, which cycle through the same set of answers. All of these keys work once the answer has appeared in the overlay.